Designing and testing new stress scenarios is one of the risk management use cases in Anthropic's guide "The AI investment firm". Agents propose new coherent scenarios, run each one through the firm's risk engine, and explain which positions drive the P&L (profit and loss). Risk committees then review these scenarios next to the standard set, which replays past market events.